The Zoom Video SDK JWT (JSON Web Token) has six claims in the authorization reference of the partner-built Zoom plugin for Claude. `app_key` is the SDK Key, `tpc` is the topic or session name, and `role_type` is 0 for a participant or 1 for a host. `user_identity` is an optional unique user identifier, `iat` is the issued-at timestamp, and `exp` is the expiration timestamp.

```javascript
const payload = {
  app_key: SDK_KEY,
  tpc: topic,
  role_type: role,
  user_identity: userIdentity,
  iat: iat,
  exp: exp
};
```